**Agent SDK Workshop: requirements**

The Agent SDK Workshop (`anthropics/agent-sdk-workshop`), which teaches agent building with the Claude Agent SDK for Python, has two requirements. The first is Python 3.10 or later, because the SDK uses modern type syntax. The second is an Anthropic API key. Nothing else is needed: every tool in the workshop is backed by local mock data, so participants connect no external services and supply no extra credentials.